HIPAA readiness is one of two data handling items listed for the Claude Platform feature that attributes answers to developer-supplied documents, the other being zero data retention. Its status is eligible for requests to `/v1/messages`. The zero data retention entry carries a note about restrictions on Covered Models, while the HIPAA entry has no such note. This feature is named search results and uses the `search_result` block type.